A professional services firm is building an internal assistant on Claude. Lawyers will search contracts, analysts will search earnings reports, and engineers will search the firm's repositories. The team wonders whether a general-purpose search model is its only option for such different material.

Search by meaning relies on embeddings, vectors that represent text numerically. Anthropic has no embedding model of its own, but Voyage AI by MongoDB offers models specialized by domain. Legal tasks go to `voyage-law-2`, finance-related tasks go to `voyage-finance-2`, and code retrieval and agentic coding go to `voyage-code-4`. More domain-specific training data generally yields better in-domain embeddings.

The choice is made through the `model` argument in the `voyageai` Python package:

```python
import voyageai

vo = voyageai.Client()
clauses = ["Either party may terminate with notice."]
embds = vo.embed(clauses, model="voyage-law-2", input_type="document").embeddings
```